Two minutes after sending her request, Noor is still waiting and wonders whether something has broken. She is a freelance copywriter who asked Claude on Claude.ai to turn a client's presentation into a LinkedIn carousel, a Twitter thread, five emails, podcast talking points and an infographic outline, each as its own file. Her usual questions come back much faster.

A longer wait is expected here. A task that produces several files, such as this multi-channel content package, may take longer than usual, because Claude creates each deliverable individually. The complete package can be expected to take a few minutes. Noor lets the task run and allows for those minutes when planning her day, which means she doesn't send the request seconds before the call where she intends to show the drafts.